# Troubleshooting: Always allow is not remembered on an SSH host

**Symptom.** In a Code session on an SSH host, a user of Claude Desktop on 3P chose **Always allow** for a tool of an MCP server listed in the `managedMcpServers` key. A later session on that host asks for approval again.

**Check the version.** Claude Desktop keeps these approvals for later sessions on the host in version 20.10192.0 or later. That rule excludes a built-in connector's write tools. For the built-in Microsoft 365 connector, Claude Desktop 20.24353.0 or later also keeps **Always allow** on an SSH host for the write tools that offer that choice.

**Check the SSH client.** The approval for a managed server's tool carries over only if the connection uses the device's OpenSSH client. Over the app's built-in SSH client, it lasts for the session only.

**Check the server's entry.** Claude asks again after the administrator changes how the entry connects, for example by giving it a new address.

**Check two configuration keys.** If `mcpPersistentAlwaysAllowEnabled` or `mcpWriteToolsAlwaysAllowEnabled` is `false`, Claude Desktop neither keeps new approvals of this kind nor uses existing ones. The reach of the two keys differs in Claude Desktop 20.12914.0 or later: `mcpWriteToolsAlwaysAllowEnabled` no longer affects tools that the server marks as read-only, while `mcpPersistentAlwaysAllowEnabled` set to `false` still ends the approvals for every tool.

**Check whether the user removed it.** Users can remove these approvals in **Settings > Code**, under **Allowed connector tools for SSH**. The same place solves the opposite problem, where a tool no longer prompts and the user wants it to ask again.